**What If the Stress-Tester Built This: an overview of the plugin**

"What If the Stress-Tester Built This" is a plugin listed in the Claude marketplace on claude.com. Its maker is Lex from SigmaStudioz. The listing opens with the plugin's central idea, which is to "run the worst day before trusting a plan." A plan is examined under its worst conditions first, and trust comes afterward.

According to the listing, the plugin gives a plain-verdict review when a user asks to have the Stress-Tester take a look. The listing names six things that this review covers:

1. the damage in numbers
2. the feedback loop that grows the damage
3. a circuit breaker with a trip point
4. bad-day rules written while calm
5. the plain honest check first
6. who holds the stop

Two of these terms come from general engineering use. A feedback loop is a cycle in which the result of a process feeds back into the process. A circuit breaker is a mechanism that halts a process, and its trip point is the threshold at which it does so.

The plugin includes one skill, whose name is `what-if-the-stress-tester-built-this`. Its stated purpose is narrower than the review of plans in general. The skill is meant for pre-launch reviews, meaning reviews held before a change goes live, and the changes it targets are those that can repeat an irreversible action during an outage. An irreversible action is one that cannot be undone once it has happened.